**What can go inside one item of the `configs` array on the Claude Managed Agents toolset, and which tool names are valid?**

An item in the `configs` array of `agent_toolset_20260401` overrides the defaults for one built-in tool. It looks like this:

```
{ "name": "...", "type": "...", "enabled": bool, "permission_policy": {...} }
```

`name` picks the tool and takes one of eight values: `bash`, `read`, `write`, `edit`, `glob`, `grep`, `web_fetch` or `web_search`. `enabled` switches that tool on or off, and `permission_policy` controls how its calls are approved. `type` repeats the value of `name` and can be omitted from requests.

The two web tools take more than this common shape. Entries for `web_search` and `web_fetch` also accept web settings; those tools can be restricted with `allowed_domains` or `blocked_domains`.